**Claude Tag seems to have saved something wrong about one of our channels. Can I see what it stored, and can it be corrected?**

Yes to both. Open the Claude Tag Activity page at `claude.ai/admin-settings/claude-tag/audit` and select the **Memory** tab. It shows each scope's memory files, where a scope is a workspace or a channel, and you can read what Claude has saved for that scope.

Owners can also edit or delete entries on that tab, so an Owner can rewrite the incorrect entry or remove it. The Activity page opens only for Owners of your Claude organization. If you don't hold that role, ask an Owner to make the change.